# Worked Example: Tracing Two Emitted Events

This trace uses the Python shapes from the non-normative SDK guidance of SEP-3415, the MCP Events Extension (created 2026-10-05). The server defines two hooks for `incident.created`:

```python
@server.event(name="incident.created", ...)
class IncidentCreated:
    @staticmethod
    def match(ctx: Context, event: Event, arguments: dict) -> bool:
        sev = arguments.get("severity")
        return sev is None or event.data["severity"] == sev

    @staticmethod
    def transform(ctx: Context, event: Event, arguments: dict) -> Event:
        if arguments.get("redact_pii"):
            return event.replace(data={**event.data, "reporter": None})
        return event
```

Three subscriptions are active: A with `{"severity": "P1"}`, B with `{"severity": "P2"}`, and C with `{"redact_pii": true}`.

**Event one: broadcast.** PagerDuty's webhook fires for every incident, whatever subscribers asked for. A P1 incident arrives, and the server calls `server.emit(Event(name="incident.created", data={...}))` with no subscription ID. The SDK visits each active subscription for that name and calls `match`, then `transform`.

- A matches on severity and receives the payload unchanged.
- B fails `match` and receives nothing.
- C has no severity argument, so it matches, and `transform` sets `reporter` to `None`.

Without `match`, all three would have received the event. Without `transform`, C would have received it as emitted. The author supplies these hooks because the meaning of arguments is author-defined and the SDK cannot evaluate it generically. Each call also gets `ctx`, holding the principal and request metadata of that subscription.

**Event two: targeted.** For Slack, the server set up a separate upstream listener per subscription, so it already knows the recipient:

```python
async def on_slack_message(subscription_id, message):
    server.emit(Event(
        name="slack.message",
        data={"text": message.text, "channel": message.channel, ...}
    ), subscription_id=subscription_id)
```

The event goes to the one subscription with that ID.